By default, Anthropic turns away a JWT-SVID (SPIFFE identity token) from Idira Secure Workload Access that lasts more than `3600` seconds, measured as `exp` minus `iat`. You have a choice of remedy: shorten the tokens by lowering `jwt.token_ttl` on the trust domain, or accept longer ones by raising the federation issuer's maximum lifetime in the Claude Console. The Workload Identity Federation failure that prompts this choice shows up on the Authentication events tab as `jwt_lifetime_too_long`.